Plain text is enough to report what a tool found. A forecast string can go back to Claude through the Messages API as is, inside a message under the `user` role, together with the ID of the call that it answers. The string is the block's `content`, the ID is its `tool_use_id`, and the block's `type` is `tool_result`:

```json
{
  "type": "tool_result",
  "tool_use_id": "toolu_01T1x1fJ34qAmk2tNTrN7Up6",
  "content": "Morning fog, then sun. High of 64°F, wind 15 mph."
}
```